A BAA (Business Associate Agreement) with Anthropic, taken alone, leaves Enterprise Frontier Safeguards (EFS) available on Claude Platform on AWS, where EFS is in beta. The path changes for a company that also has Legacy Zero Data Retention (ZDR). With both in place, use EFS in a new organization. Don't confirm that the current organization is free of protected health information (PHI), whether in the Verification Portal or through your account team.